**Will Anthropic tell me when a user disconnects?**

*My plan is to clean up records in our database whenever Anthropic signals that someone unlinked our app or closed their Claude account. Safe to build on that?*

Don't build on it. With Sign in with Claude (beta), which lets people sign in to your app using their Claude account, you shouldn't rely on Anthropic to notify you when someone unlinks your app. The same goes for someone deleting their Claude account.

Design your cleanup so that it doesn't depend on such a message arriving. Plan for locked-out users too: people who signed up with Claude have no password with you, so they need a way to recover their account.